**Q: Is there ready-made text for the message that gets a silent Claude agent to check in? I'd rather borrow than draft.**

**A:** Yes. Anthropic's Python example for the Claude API uses this sentence:

```python
REMINDER = (
    "The user hasn't heard from you in a while: "
    "say in a few words what you're doing, then continue."
)
messages.append(
    {"role": "system", "content": REMINDER, "clear_at": "next_user_message"}
)
```

The wording does two jobs. "In a few words" requests a brief status, and "then continue" tells Claude to carry on with the work. The `clear_at` field makes it a turn-scoped system message, an instruction that lasts until the next user message. That feature is in beta, enabled in the example by `mid-conversation-system-clear-at-2026-08-21`. Send the text after the tool results, only after several silent steps, and at most two or three times if the turn stays quiet.